Ten golden examples are enough to begin deciding whether subagents (agents with their own context window, tools and instructions) should be folded into one main agent loop, Anthropic says in its October 22, 2026 article by Diane Sarkis. Ownership is split in the arrangement Anthropic has seen succeed: smaller sets travel with each skill and belong to the team behind it, while a single end-to-end set is shared and held by a central team. Building this eval set comes first in Anthropic's staged path from a multi-agent system to a single agent loop.